`BetaManagedAgentsSessionAsyncToolsEnabledParams` is the Anthropic C# SDK type that switches on async tools for a Claude Managed Agents (beta) session. A new instance, constructed with no arguments, is assigned to the `AsyncTools` property of the request sent to `client.Beta.Sessions.Create`, alongside the IDs of an existing agent and environment.

```csharp
using Anthropic.Models.Beta.Sessions;

var session = await client.Beta.Sessions.Create(new()
{
    Agent = agent.ID,
    EnvironmentID = environment.ID,
    AsyncTools = new BetaManagedAgentsSessionAsyncToolsEnabledParams(),
});
```